An intervention specialist must write support plans for a dozen struggling readers and wonders which parts of that work an AI system could help with. On Panorama's educational platform, according to Anthropic's case study, Claude powers three capabilities besides the Solara generative AI tool. Dynamic data summaries generate personalized insights drawn from multiple educational data sources. Pattern recognition identifies trends and connections across datasets so that targeted interventions can be developed. Strategic recommendations offer AI-driven guidance to educators who are developing personalized support plans. For the specialist, the third capability speaks most directly to the plans on her desk. Panorama, a K-12 education company, runs Claude in Amazon Bedrock.